**`helm upgrade` to `closed` egress: the order of steps**

`helm upgrade` applies `egress.mode: closed` to an existing Kubernetes install of self-hosted Claude Managed Agents. The switch permanently deletes all sessions' `/workspace` files, finished sessions included, so work in this order:

1. Let running sessions finish.
2. Copy the files that you need.
3. Remove the sandboxes of earlier sessions.
4. Upgrade:

```bash
helm upgrade cma kubernetes/chart --namespace cma -f cma-values.yaml --wait
```

A first install uses `helm install` with identical arguments. On Azure Kubernetes Service (AKS), meet the requirements for `closed` mode beforehand.